The **Report desktop usage to this organization** switch, on the **Telemetry & updates** page of the Enterprise Admin Console, controls usage analytics for Claude Desktop: session, token, and estimated-cost counts per user, conversation, and model. It is off by default, and users' apps report new counts to Anthropic only while it is on. The counts contain no prompt, response, or file content. Turning the switch off doesn't delete counts that Anthropic already received. If an administrator deletes the stored counts, Anthropic keeps a record of the request.